**We want bulk reading to land on our low-cost worker whether the Managed Agents lead spawns a few subagents or kicks off a big workflow run. What's the full config?**

List the worker in both places and disable inline agents in both. For Claude Managed Agents (beta) with the Python SDK, where `worker` is the cheaper agent you created earlier, pass this to the lead's `client.beta.agents.create(...)`:

```python
multiagent={"type": "multiagent_20261001",
            "subagents": {"type": "enabled", "predefined_agents": [worker.id, {"type": "self"}],
                          "inline_agents": {"type": "disabled"}},
            "workflows": {"type": "enabled", "predefined_agents": [worker.id],
                          "inline_agents": {"type": "disabled"}}},
```

The `subagents` half covers threads, the context-isolated streams that delegated agents run in, and also lists `self`, meaning copies of the lead. The `workflows` half covers workflow runs, used for work with many pieces, and names the worker alone.